A tooling engineer has a half-formed Model Context Protocol (MCP) proposal and wants people to see it evolve, though no group has agreed to back it. A draft pull request is the place for developing a proposal in the open.

Until a working group or the Core Maintainers agree to sponsor it, a Specification Enhancement Proposal (SEP) stays a draft pull request. It is not yet in the SEP process, its `Status` header stays unset, and the `wg-support-needed` label marks it. He should not confuse this with the `draft` status, which applies only once a sponsor exists.

There is a time limit. After 180 days without a sponsor, the SEP is marked `dormant` and its pull request is closed. Dormant is not rejected: finding a sponsor and reopening the pull request returns it to `draft`.